# Recipe: trying a different Claude model in an existing eval

This recipe assumes an eval in the `/claude-api build-eval` layout, with rows in `results.jsonl` and report settings in `.claude/hillclimb/<flow>/_state.json`.

1. **Confirm that the swap takes effect.** Write each row's `model` from the API response, not from the config file. Make the runner fail an attempt loudly if the served model differs from the request, allowing only documented alias-to-snapshot resolution. A provider fallback or capacity reroute would otherwise invalidate the comparison unnoticed.

2. **Keep rates out of the runner.** `cost_usd` is derived afterwards from each row's `model` × `usage`, so no stale price survives the swap. Cache writes cost 1.25× the input price; the cache read price differs by model.

3. **Record the judge.** For a model-graded eval, add `judge_model` and `judge_usage` to the row. Without them, as much as half of the real cost is hidden.

4. **Supply a price if needed.** When the model is absent from the full viewer's built-in price table, add a `prices: {model_id: {in, out}}` map to `_state.json`.

5. **Check the performance keys.** The viewer's default perf columns read these names exactly: `latency_s`, `tool_calls`, `web_searches`, and `usage` with `input_tokens`, `output_tokens`, `cache_read_input_tokens` and `cache_creation_input_tokens`. If the app never searches the web and the runner does not track `web_searches`, declare the fields actually measured in a `perf_fields` list in `_state.json`; the table then shows those instead of zeros.

6. **Reconcile after the run.** The assertion in step 1 sees only response fields, and a fallback may not appear there at all. Where provider usage or billing records are available, compare the run's totals with them.